**Q: Does any tooling exist for auditing code whose changes to conversation history invalidate `thinking` blocks? I'd like to know the extent of the problem as well as get a fix.**

Run the preserved thinking migration subcommand of the `claude-api` skill, an open-source Agent Skill that is bundled with Claude Code:

```text
/claude-api preserved-thinking-migration
```

It does three jobs for Messages API code. It finds the history edits that invalidate `thinking` blocks, it measures them, and it fixes them. The measuring step is the part that addresses your question about extent. Don't confuse this subcommand with `/claude-api migrate`, which is a separate guide for moving to a newer Claude model.